Filmmakers check eligibility through a festival's submission assistant, which reproduces whole clauses of the entry regulations under every answer. The prompt asks Claude to write those clauses out, so each quoted word is generated as output. The developer wants to keep the quotes and spend less.

Enabling citations in the Claude API might lower the cost. When the regulations go in as a document with `citations.enabled=true`, each citation carries the quoted passage in a field named `cited_text`, and that field does not count toward output tokens. The app can display it under the answer in place of the quotes the model used to write.

Savings are possible, not promised. They apply to prompt-based designs that ask Claude for direct quotes, and enabling citations slightly increases input tokens because of system prompt additions and document chunking.